# Porting a channel export from shell to Python

A shell script that exports channels through the Claude Tag API (in beta, and limited to Claude Enterprise organizations) usually contains a paging loop. It needs one: with cURL, or with the `ant` CLI's `--format raw`, the caller requests each page. The CLI without that option and the SDK's auto-paginating iterator fetch further pages themselves.

In the Anthropic Python SDK the loop reduces to this:

```python
client = anthropic.Anthropic()

channels = client.beta.organization.claude_tag.slack_channels.list(
    slack_workspace_id="T01ABCD2EFG"
)

for channel in channels:
    print(f"{channel.id}: {channel.slack.channel_id}")
```

The argument is Slack's own workspace ID, and iteration requests more pages as needed.

## What changes in the port

**`limit` is not a cap.** A shell script that sent one request got at most `limit` results. The iterator continues past the first page, so `limit` sets only the size of each page.

**One channel needs no loop over pages.** Adding `slack_channel_id` to the call makes it a lookup of a single channel. It ignores the cursor and any valid limit, and the response has no cursor.

## What stays the same

**Order.** Results arrive newest first by `created_at`. No other order exists, so an alphabetical export has to be sorted after fetching.

**Page size.** `limit` defaults to 20, and every list answers `400` to a value outside 1–100.

**Stable parameters.** Any part left in cURL must keep all query parameters other than `page` identical between pages. Switching `include_inherited`, which selects stored or inherited values, partway through returns `400`.